The technical founder of a two-person startup has written a long page in Notion describing a new booking feature. It explains what the feature should do, but nobody can start building from it, because there are no individual tasks and no statement of when each piece counts as done. She would like Claude Code to do the implementation.

The gap between a spec and buildable work is what notion-spec-to-implementation covers. This skill is included in Notion Memory, a plugin in the Claude marketplace. According to the plugin's listing, it turns product or tech specs into concrete Notion tasks that Claude Code can implement. It does so by breaking spec pages down into detailed implementation plans with clear tasks and acceptance criteria, the conditions that a task must meet to be accepted. Her booking page is the spec; the output is a plan with tasks in Notion.